Priya runs a payments engineering group and keeps a short list of talks to put on her calendar. She wants to hear from someone who leads engineers at another company about how AI fits into a manager's own job, and she needs the date, the time and the speaker.

The webinar "AI as an Engineering Leadership Multiplier", listed on claude.com, matches that need. It is dated Oct 8, 2026, from 12:00 to 1:00 PM PT, and its featured speaker is Sudheer Anne, Head of Engineering, Capital at Stripe. The session belongs to the Guest Lecture: Leadership in Engineering series. One condition matters if Priya quotes it to her team: the views expressed in that series are the speakers' own, not Anthropic's.